Two tokens are involved when an Okta-identified workload reaches the Claude API. The first is a signed JSON Web Token (JWT) from Okta, an OIDC access token issued to a service application under the OAuth 2.0 `client_credentials` grant. The second is a short-lived access token that Anthropic hands back in exchange for that JWT. The usual way to prove identity to Okta is `private_key_jwt`, which leaves no shared secret to store. This arrangement is Workload Identity Federation (WIF), with Okta as the workload identity provider.